Setting up alerts, choosing chart types, styling charts, querying Collector metrics, connecting an MCP server and building dashboards each have a matching skill in one Claude marketplace plugin. In that order, the skills are `chart-alerts`, `chart-generation`, `chart-styling`, `collector-queries`, `connect-betterstack` and `dashboard-builder`. All six are listed under "What's included" on the page for the Better Stack plugin.